**Interview or hand-write: two routes to a Claude Code verification skill**

Writing a skill is the most common way to encode repetitive steps into a verification loop, the cycle in which Claude checks its work and attempts to fix it. Delba de Oliveira's July 22, 2026 article describes two routes to one.

**Route one: be interviewed.** The article calls this the fastest way. Install the skill-creator plugin and let Claude question you about your process:

```
/skill-creator Create a skill for verifying frontend changes end-to-end. Interview me about my workflow.
```

**Route two: write the file yourself.** Drop a markdown file in `.claude/skills/` inside your project, at a path such as `.claude/skills/verify-log-hygiene/SKILL.md`. The simplest verification skill needs only a few lines of frontmatter and a body of instructions. The article's example opens with three frontmatter fields, `name`, `description` and `allowed-tools`:

```markdown
---
name: verify-log-hygiene
description: Check that error logs include the request ID and never
  include the request body. Use when the diff touches error handling
  or logging.
allowed-tools: [Read, Edit, Grep]
---
```

The instructions for Claude follow below the closing `---` line.

**Before either route: putting the check into words.** A developer who struggles to articulate a check is advised to ask Claude for best practices first and then edit the result. The developer's own version probably departs from those practices on a few specific points, and the article says those differences are exactly what should be captured.